The quickstart for the fraud-detection skill in Anthropic's Claude for Healthcare plugin begins in `skills/fraud-detection` with a one-time fetch of about 2GB of reference data into `data-cache/`. The user then follows LOAD-CLAIMS.md to populate `corpus.duckdb` from a claims extract, launches `claude` and runs `/fraud-detection`.

```bash
cd skills/fraud-detection
export CLAUDE_HEALTHCARE_DATA="${CLAUDE_HEALTHCARE_DATA:-$HOME/.claude/data/healthcare}"
node scripts/fetch-reference.js 2026q3
# follow LOAD-CLAIMS.md to populate corpus.duckdb
claude   # then: /fraud-detection
```

The per-finding fan-out can be watched live with `/workflows`.